**To get US-only inference on Claude Models on Google Cloud (Anthropic managed), do I point `ANTHROPIC_GOOGLE_CLOUD_LOCATION` at a US region?**

No. That variable sets the location, which defaults to `global` and should stay there. The location is one of the values from which the base URL is built, and it is separate from where inference runs.

US-only inference is requested with `inference_geo`, set to `"us"` on each request. A Messages request body would look like this:

```json
{
  "model": "claude-opus-5-6",
  "max_tokens": 1024,
  "inference_geo": "us",
  "messages": [{"role": "user", "content": "Hello, Claude"}]
}
```

The URL for such a request still contains `locations/global`. Because the setting is made per request, include it in every call that should run in the US.